**Building a deepfake filter on Claude's vision**

*Claude is an AI, so surely it recognizes pictures that another AI produced? I'd like to screen reader-submitted news photos with the Claude API.*

That assumption doesn't hold. Determining whether an image is AI-generated is outside what Claude can do, and if you put the question to it anyway, the answer might be wrong. A reply labeling a photo as real or synthetic is therefore no basis for accepting or rejecting a submission. Claude's vision can interpret and analyze what a picture shows, but you shouldn't rely on it to detect fake or synthetic images, so don't make it your authenticity check.